**Claude Code returns a 400 for one model, and it's missing from `/model`. We sign in through a Claude apps gateway. Why?**

Your gateway policy probably doesn't grant that model. In Claude Code sessions signed in to a Claude apps gateway through `/login`, a request for a model outside the policy returns 400, and the `/model` picker is filtered to the policy's `availableModels` allowlist.

The restriction applies from the first request. It covers the model a session starts on before you have picked one, so administrators should make sure sessions start on a model the policy allows.